**Q: We submit message batches through the Anthropic TypeScript SDK on version 0.32.0, and I'd like to clean up old ones. Why can't I find a way to delete a batch?**

Deletion was added after your version. The Anthropic TypeScript SDK (`anthropic-sdk-typescript`) got the message batches API in version 0.29.0, released on 2024-10-08. The message batch delete endpoint followed separately in version 0.34.0, released on 2024-12-20.

Version 0.32.0 dates from 2024-11-04, between the two, which explains why you have batches but no delete endpoint. Upgrading to 0.34.0 or a later release gives you the endpoint.